Support staff at a marina-booking platform sometimes hear that the berth-assignment agent "can't reach the harbor system." A developer is adding a diagnostic panel with two boxes: one describing the marina's container of secrets, the other describing the single saved login in question. His draft fills both boxes from one request.

Claude Managed Agents (beta) answers these with two different reads. The container is a vault, and the saved login is a credential inside it.

```
GET /v1/vaults/{vault_id}                               GetVault
GET /v1/vaults/{vault_id}/credentials/{credential_id}   GetCredential
```

GetVault gets the details of the vault itself, which suits the first box. GetCredential gets the credential's metadata, so the second box should be designed around metadata. From Python or TypeScript, the equivalents are `client.beta.vaults.retrieve` and `client.beta.vaults.credentials.retrieve`.